**Why one person has different IDs in test and production**

A developer signs in to a test app and then to the production app with the same Claude account, and the two ID tokens identify them differently. That is expected in Sign in with Claude (beta): every OAuth app receives its own identifier for a given person, and the identifier stays constant across sign-ins to that app. Accounts are found by this identifier, not by email address, and a match means the app can start its own session. The identifier is the ID token's `sub` claim.